During a sourcing round, a design engineer takes a call from one bidder and clarifies a tolerance. The other bidders never hear the answer, and he realises they may now be pricing slightly different jobs.

The response schedule in the bid-comparability reference of the supplier-quote-request skill, in the Claude for Manufacturing plugin, is built to prevent that. It says the quote request should include three things:

- A due date for the response
- Who to send the response to, and how
- A named contact for technical questions, with a note that answers given to one bidder will be shared with all

The reference says sharing answers is both fair and the thing that stops a scope drift nobody sees. Had the engineer been the named contact under that note, his clarification would have gone to every bidder.